**Does a Slack workspace stay on the model that was default when it connected?**

For newly connected Slack workspaces, it stopped doing so on September 24, 2026. Rather than holding on to the default model from the moment of connection, those workspaces tracked whichever model was currently the default. The change was described for newly connected workspaces, and it shipped in the Claude Code 2.1.282 release as an update to Claude Tag.